# Decision guide: which Claude API error means a money limit?

Spending and payment problems on the Claude API surface under three different status codes. Identifying the right one decides whether you edit a limit, fix a payment method or wait.

**You received a 402.** The type is `billing_error`, and your billing or payment information has a problem. Review the payment details in the Claude Console. Customers of Claude Platform on AWS review them in AWS Marketplace instead.

**You received a 400, and the request looks valid.** A spend limit that you set on an organization or workspace produces a 400 once usage reaches it. The Claude Code workspace differs from the rest: its limits can answer with a 429.

**You received a 429.** The type is `rate_limit_error`, but a rate limit is only one possible cause. The candidates include:

* The organization hit a rate limit.
* The organization reached the monthly spend cap of its usage tier.
* A spend limit on the Claude Code workspace was reached.
* Usage climbed sharply and met the ramp limits, which can trigger a 429 while you are still under your rate limits.

The tier cap needs separate handling. Its 429 comes without a `retry-after` header, the header that states how long to wait, and requests go on failing until access resumes. A retry loop makes no progress in the meantime. To separate the cap from a rate limit in a program, check the error code.

The two kinds of ceiling are easy to confuse. A limit you chose for an organization or workspace returns 400, apart from the Claude Code case, while the usage tier's monthly cap returns 429.